**I'm building a small admin screen that shows the values under each of our project tag keys. How do I get those values from the Claude API, and how will they be sorted when they come back?**

A project tag key has a list of values, and the Claude API's beta Organization endpoints return that list with this call:

```
GET /v1/organizations/apps/project_tag_keys/{project_tag_key_id}/values
```

The values are ordered by their lower-case form, so capitalization does not decide where a value lands in the list. This ordering differs from that of the tag keys themselves, which `GET /v1/organizations/apps/project_tag_keys` lists newest first.